**Will a custom HTTP client skip my Anthropic SDK middleware?**

*I'm about to set `http_client` on my Python client. I've always assumed that once you bring your own transport, the SDK's interceptors stop firing. Do I need to move my logging into the HTTP client?*

You can leave the logging where it is, because a replacement HTTP client does not bypass middleware. Middleware is the chain of functions you register to run around each request, and the HTTP client sits at the end of that chain.

Every middleware runs its "before" code, the part ahead of `call_next(request)`, and only then does the request arrive at the HTTP client. For the last middleware in the chain, `call_next` is what sends the request through that client. The same holds when you set `fetch` in TypeScript or `option.WithHTTPClient()` in Go.